**A request rejected for retrieved passages in the assistant turn**

Some developers attach retrieved passages to the assistant turn that called the search tool, reasoning that the assistant asked for them. The Claude Messages API rejects that request. The assistant message should carry only its own content, such as text and the `tool_use` block. The passages belong in the following user message, inside a `tool_result` whose `tool_use_id` matches the call. The rule behind this is that `search_result` blocks, the citable passages with a source and title, may appear only in user messages, tool results included.